Each customer of a genealogy site pays a flat fee for a family-history report, so the developer polls usage in a loop and kills any assistant run that gets too expensive. Claude Managed Agents can enforce the ceiling itself. The optional `budget` object on session creation sets a hard dollar cap on that session's spend, with the shape `{type: "limit", max_list_cost: {amount, currency}}`.

The amount is in cents: `"500"` means $5, so a $5 limit must not be written as `"5"`. When the cap is reached, the session pauses in the `idle` status, and its `stop_reason` gives more information about why work stopped.

Timing matters as well. A budget can be changed or removed later, but it can never be added to a session created without one. The site should therefore include `budget` in every create call where a limit might be wanted.